**Which endpoint lists valid Jira values?**

An agent working with Jira Cloud often needs the valid values for an issue, and the jira plugin in Anthropic's claude-tag-plugins repository names an endpoint for each kind. Issue types come from `GET /rest/api/3/issuetype`, and labels arrive in pages from `GET /rest/api/3/label`. Every status is available at `GET /rest/api/3/status`, a single one at `/rest/api/3/status/{idOrName}`, and the rollups `To Do`, `In Progress` and `Done` at `GET /rest/api/3/statuscategory`. Because the list-all endpoints for priorities and resolutions are deprecated, those two are read with the paged `GET /rest/api/3/priority/search` and `GET /rest/api/3/resolution/search`.